**Format of the `plugins` input**

The `plugins` input of the Claude Code GitHub Action identifies a plugin to install, in the form `plugin-name@marketplace-name`. The part before the `@` is the plugin. The part after it is the marketplace's name, which is taken from the marketplace's own manifest and not from its repository URL. This value installs the `code-review` plugin from the marketplace named `claude-plugins-official`:

```yaml
plugins: "code-review@claude-plugins-official"
```